**Hi! I'm poking around the create-cowork-plugin skill and wondering whether it comes with exact formats or full sample plugins I could look at.**

It comes with both. The create-cowork-plugin skill, in the cowork-plugin-management plugin of Anthropic's knowledge-work-plugins repository, lists two reference files as additional resources:

- `references/component-schemas.md` holds detailed format specifications for every component type: skills, agents, hooks, MCP, legacy commands and CONNECTORS.md.
- `references/example-plugins.md` holds three complete example plugin structures at different complexity levels.

The skill's implementation phase points to `references/component-schemas.md` for exact formats when each component is created. Legacy commands are the older single-file `.md` slash commands kept in a `commands/` directory, which still work, though new plugins should use skills.